# How to start, find and close Claude Code cloud sessions without losing work

These steps use additions from the Claude Code 2.1.359 release (January 5, 2027) to Claude Code on the web and to the VS Code extension.

1. **Start the session.** If GitHub refuses a new cloud session access to its repository, click "See how to fix". Claude Code on the web added this button in the release, and it opens a check of your GitHub access in settings.

2. **Find the session from VS Code.** The Cloud list gained search by branch. It also gained an "Open on claude.ai" button for when you want the session on claude.ai.

3. **Refresh what you opened.** When you have opened a cloud session in VS Code but haven't continued it locally, the "teleport again" link gets its latest messages.

4. **Act on loss notices.** Some cloud sessions show a notice when their unpushed work or files could soon be lost. The notice also says how to keep them, so follow what it tells you. It was added for some cloud sessions, not all.

5. **Check before you archive or delete.** Claude Code on the web added a warning that appears before you archive or delete a cloud session with files that aren't on GitHub. Its scope is narrow: some sessions started without a repository, on individual plans. For any other session, the absence of a warning does not show that your files are on GitHub, so verify that yourself first.